# Briefing: personal Microsoft accounts in Claude

**What was announced.** Anthropic's changelog entry "Connect a personal Microsoft account to Claude" announced that individual users can link their own Microsoft account to Claude. Four kinds of account qualify: Outlook.com, Hotmail, Live, and MSN. The connection brings in two Microsoft services, Outlook and OneDrive, and it runs through Claude's Microsoft 365 connector. The changelog files the entry under the product Claude, the feature Plugins, and the account type Individual.

**Who gets it.** The personal account connection works on four Claude plans: Free, Pro, Max, and Ultra. No admin is needed, so the account holder makes the connection alone. People on Team and Enterprise plans aren't shown the personal account option.

**What Claude can do once connected.** The announcement lists four kinds of work:

- searching the user's mail and files
- drafting and sending email
- managing the user's calendar
- creating or updating files in OneDrive

The list goes beyond looking things up. Besides finding a message or a document, Claude can send mail, manage the calendar, and write to OneDrive.

**What is left out.** Four things are not currently part of a personal account connection: SharePoint, Teams, shared mailboxes, and inbox rules. Anthropic words this limit in the present ("doesn't currently include"), describing the feature as it stood at the announcement. A Hotmail user on the Pro plan can therefore have Claude draft and send a reply, but can't use this connection for inbox rules or a shared mailbox.